The Google Ads and Meta Ads Skills plugin by PaidSync.ai, found in the Claude marketplace, names eleven areas of coverage in its listing. They are wasted spend, search terms and negatives, account audits, budget pacing, ad copy, conversion tracking, a full Search campaign build, call and offline conversions, cookie consent loss, location campaigns and agency weekly checks. This list is the plugin listing's own description of what the skills handle.